**Design note: an output collector for Claude Managed Agents sessions in Java**

*Purpose.* After an agent finishes a job in a Managed Agents session (beta), our service copies the files it produced to local disk, one directory per session. It uses the Anthropic Java SDK.

*Scoping.* The listing is `client.beta().files().list(...)` with `FileListParams` from `com.anthropic.models.beta.files`. Setting `scopeId` to the session ID restricts it to that session's files, and the request adds the beta `managed-agents-2026-04-01`. We iterate with `autoPager()`.

*Filtering.* That scoped list includes the files we mounted into the session as well as the agent's output. We skip every entry that is not downloadable, treating an absent value as false.

*Naming on disk.* `entry.filename()` was chosen by the agent or by whoever uploaded the file, so it is never used to build a path. Files are stored under their file ID, and the name is only printed.

*Two namespaces.* Listing uses `client.beta().files()`, and downloading uses `client.files()`.

```java
var outDir = Files.createDirectories(Path.of("session_files", session.id()));
var page = client.beta().files().list(FileListParams.builder()
    .scopeId(session.id())
    .addBeta("managed-agents-2026-04-01")
    .build());
for (var entry : page.autoPager()) {
    if (!entry.downloadable().orElse(false)) continue;
    try (var download = client.files().download(entry.id())) {
        Files.copy(download.body(), outDir.resolve(entry.id()), StandardCopyOption.REPLACE_EXISTING);
    }
    System.out.println(entry.id() + " " + entry.filename());
}
```

*Timing.* Once the session goes idle, output files may need a few seconds before they are listed. The collector therefore does not treat an empty first pass as final and runs again after a short wait. `REPLACE_EXISTING` lets the second pass overwrite files that the first pass already saved.